**The AWS route where Anthropic handles retained data**

Organizations reaching Claude through AWS have two routes that differ in how data retained for covered models (Mythos-class and other designated models, with 30-day retention) is treated. On Amazon Bedrock, retained data stays in AWS. On the other route, retention is set per workspace and the data is handled by Anthropic under the controls that apply to the direct Claude API. That second route is Claude Platform on AWS.